**Q: Order of operations in Claude for Manufacturing's model adaptation: change the parameters, then save-as?**

The other way round. Step 2 of the procedure in `adapt-prior-model.md` saves the open model under its new name before any parameter changes. Claude then confirms, with a read-only call and by name, that the active document in Fusion is now the new one, and it does this before the first write. From that point every write lands in the new document. If the check shows that the prior model, meaning the existing model the run started from, is still the active document, Claude is told to stop. The new name follows the convention of whichever skill called the procedure.